**What happens if I make a typo in one `sshConfigs` entry? Do users lose one SSH connection or all of them?**

It depends on where the key lives. In the Claude Desktop configuration, Claude Desktop ignores only the entry with a missing or invalid field, such as an `sshPort` value written in quotes, and keeps the rest. Claude Code's managed settings are stricter: a single invalid entry makes Claude Code drop the whole `sshConfigs` key from that file or policy, and the app shows no message. Other keys there still apply, including `disableDesktopLocalSessions`, which turns off Code sessions on the device. If every connection from Claude Code's managed settings vanishes from the environment picker, look for one bad entry.